Claude Opus 5.5 needs a specific set of uploads as required context when it stress-tests a financial plan. The user provides four kinds of documents: tax returns, investment account statements, Social Security benefit estimates and a monthly expense breakdown. These files supply the detail behind the situation that the user describes in the prompt.